# Side by Side: `workflow_run.error` and `workflow_run.status_ended`

Both of these Claude Managed Agents (beta) events can bring bad news about a dynamic workflow run, a job that a session's agent starts across many threads. They play different roles.

| | `workflow_run.error` | `workflow_run.status_ended` |
|---|---|---|
| Purpose | Reports an error or a refused start | Reports the run's outcome |
| Closes the run? | No | Yes, always the final status event |
| Where the error sits | Top-level `error` | `result.error`, only if `result.type` is `"error"` |
| Error fields | `type`, `message` | `type`, `message` |

**When a run fails, both arrive.** The error event comes first. The ended event follows with `{"type": "error", "error": {"type": ..., "message": ...}}` as its `result`, repeating the same error. A client that counts each event as a failure counts that run twice, and one that stops listening at the first event quits before the run is over. Keep tracking until `workflow_run.status_ended`.

**For outcomes, read `result`.** Its variants are `completed`, `error` and `stopped`, distinguished by `type`. Check `type` before touching `result.error`, because `completed` and `stopped` have no error object. A `completed` result means the workflow finished, which is not a sign that the work passed. New `type` values can appear later.

**At the open-run limit, only the error event arrives.** By default 10 runs can be open at once. A start attempted at that limit is refused through `workflow_run.error`, with `error.type` equal to `max_workflow_runs_error` and `workflow_run_id` equal to `null`. No run was created, so there is nothing to wait for afterward.